Three groups at Fatima's company reach Claude in three ways: designers sign in with Claude subscriptions, the data team uses Microsoft Foundry, and the platform team goes through a gateway. All of them have asked whether they can let Claude Code script several tool calls at once.

They mean Code Mode, an experimental feature in which Claude writes JavaScript that makes the tool calls. It works with a Claude subscription, a Console account, or a cloud provider such as Amazon Bedrock, Google Cloud's Agent Platform, or Microsoft Foundry. The designers qualify on Claude Code v2.1.323 or later. The data team needs v2.1.331 or later, the minimum for cloud providers. The platform team is out, because Code Mode can't be used through a gateway. It is also unavailable with Claude for Government and in any organization that uses the HIPAA configuration.